The cached prefix of a Claude Messages API request excludes tool definitions that are deferred. For that reason, when the members of a computer use or browser use toolset are marked with `defer_loading` in `configs`, the toolset entry is the wrong spot for a cache breakpoint. Choose a non-deferred tool in the `tools` array and attach `cache_control` to it.